# Handover Memo: Looking After Our Claude Tag Bundle Credentials

You are taking over the credentials that Claude Tag applies to Claude's requests to outside services. Here is what the daily work involves.

**Getting in.** We can use the Claude Tag API because we are a Claude Enterprise organization; nobody else has it. It is still a beta, with the beta header value `experimental-claude-tag-2026-10-21`. Every call to the credential endpoints needs an Enterprise Admin API key plus the Claude Tag API headers.

**Seeing what exists.** Start from `https://api.anthropic.com/v1/organizations/claude_tag/bundles/{bundle_id}`. Add `/credentials` and send `GET` for the Bundle's credentials. That list is paginated, so don't treat the first page as the whole set. Add `/credentials/{credential_id}` to fetch just one. You won't see tokens, passwords or keys in either response, because the secret fields of `auth` are always left out.

**Reading the dates.** Each credential has three RFC 3339 timestamps. Check `created_at` for when it was added and `updated_at` for its last change. Be more careful with `last_used_at`: it is `null` until the credential's first use, and afterwards it can lag behind the latest use. An old date there doesn't prove that the credential sat idle this morning.

**Changing one.** Updates use the `POST` method on the credential's own URL, the one ending in `/credentials/{credential_id}`. The response is the updated credential.

**Removing one.** Send `DELETE` to that same URL. The response names the deleted credential in `bundle_credential_id`, which is the value to copy into our change log.